**If I add `"merge"` to Claude Code's managed settings to fix our SSH sessions, does it only affect SSH?**

No, its reach is wider. Setting `parentSettingsBehavior` to `"merge"` is the fix where Claude Code's managed settings replace your Claude Desktop policy. It applies to every application that starts Claude Code under those settings, including Claude Desktop's local Code sessions, and it lets that application's allow rules and sandbox allowlists apply.

Check `sandbox.failIfUnavailable` in the same settings before you make the change. If it is `true`, sessions for which your policy asks for a sandbox then don't start on Windows, or on any machine where the sandbox can't start.